`exchange`, in the `oauth_exchange` credentials of a self-hosted Claude Managed Agents server, names the OAuth token endpoint where the server trades your callback's signed assertion for a model gateway access token. By default, that endpoint receives only `grant_type` and the assertion. If it requires more, add `client_id`, `scope`, `params`, or `auth` to `exchange`. The block can also be left out when those fields aren't enough. Your callback then gets the access token itself and returns it in its `assertion` field, and the server sends that value to the gateway.